`terminated` threads and `retries_exhausted` each remove calls from the pending list after a reconnect in Claude Managed Agents with async tools (beta). A `terminated` thread accepts no further input, so drop its calls. For an idle thread, look at its latest `session.thread_status_idle` event, matched by `session_thread_id` (Java: `sessionThreadId`; PHP: `sessionThreadID`; C#, Go: `SessionThreadID`). If that event has `retries_exhausted`, drop the thread's calls, because the server closes them when the thread next runs.